**Textbook passage: the shape of `client.Files`**

In the Anthropic C# SDK, the Claude Files API is reached through `client.Files`, and its types belong to the namespace `Anthropic.Models.Files`. Two awaited methods carry content in opposite directions, and each is best learned by what it accepts and what it hands back.

| Method | Argument | Result |
|---|---|---|
| `Upload` | `FileUploadParams` | `FileMetadata` |
| `Download` | a file ID string | `HttpResponse` |

*The input to `Upload`.* The `File` property of `FileUploadParams` holds a `BinaryContent`, the SDK's wrapper for the bytes being sent. Both `Stream` and `byte[]` convert to it implicitly, so either can be assigned as it is:

```csharp
FileMetadata meta = await client.Files.Upload(new FileUploadParams
{
    File = File.OpenRead("doc.pdf"),
});
```

To set the file name and content type, the caller constructs the wrapper and fills in three properties:

```csharp
File = new BinaryContent
{
    Stream = File.OpenRead("doc.pdf"),
    FileName = "doc.pdf",
    ContentType = new("application/pdf"),
},
```

*The output of `Upload`.* `FileMetadata` describes the stored file. Its `ID` is the identifier that messages use to reference the file. Its `ExpiresAt` reports the expiry and is `null` when the file has none.

*The output of `Download`.* The method returns neither a string nor a stream directly. It returns an `HttpResponse`, and the caller decides how to read it. `ReadAsStream()` yields a `Stream`, which suits copying the content to disk. `ReadAsString()` reads the content as a string.